**Q: We run a Claude model with preserved thinking. If our history swap after compaction is sloppy, which thinking do we lose?**

That depends on the mistake. In on-demand compaction (Claude API beta, header `compact-2026-09-04`), your application puts the signed `compaction` block first and removes the messages it summarizes. On models with preserved thinking, two errors invalidate thinking:

- **The block is missing from a request.** Thinking produced since the swap is invalidated. Earlier thinking is invalidated too, unless you resend the full history.
- **Summarized messages are left in.** The thinking already in those messages is invalidated, along with the thinking after them.

An omitted block, or summarized messages left after the block, can pass without an API error, so a successful response doesn't show that the thinking stayed valid.